A bare `404` from the beta Claude Tag API can mean a bad ID or no access to the API, and a request that names no resource separates the two. If such a request succeeds with `200`, the IDs need correcting: something in the original path, body, or query was unknown, not your organization's, or an Enterprise Grid workspace awaiting setup. A second `404` points to a missing beta header or an API that isn't enabled (Claude Enterprise organizations only). Other statuses get fixed first. The request to use is the workspace list, with no filter and identical key and headers.